**Q: Getting a bare 400 from the Claude Tag API when I send `"path_patterns": []` on a domain entry. There's no error code at all. Isn't an empty list valid?**

It isn't. In the Claude Tag API (beta, Claude Enterprise organizations only), each list in a domain entry's `match` object must hold 1–100 items, so zero items is out of range, as is 101. Each path pattern, an RE2 regular expression compared with the request's path, must be 1–1,024 bytes, which also rules out an empty string. A request outside either limit returns `400` with no error code.

If you only want the stored patterns unchanged in an update, leave `path_patterns` out. The exception is a switch between allow and block, which must send `ports`, `methods`, and `path_patterns` with the new `action`.